**Triage requests (Claude Tag use case)**

"Triage requests" is the Claude Tag use case for support, ops, IT and any other intake channel in Slack. Claude Tag is Claude in Slack, invoked with `@Claude`. In triage, Claude answers the requests that it can, flags duplicates, routes the remaining ones and rolls up themes. It needs no connection, which is Claude Tag's term for a tool an admin links for the channel. An issue tracker is optional and is used for filing.